# Reply to a help request: "My Compose tunnel has three problems"

Hi Dana, thanks for including the logs from your MCP tunnel on Claude Platform (research preview). Taking your points one at a time:

**The proxy container exits.** You saw two different messages on two runs. `cannot unmarshal !!seq into map[string]string` appears because your `routes` setting is a YAML list, and the proxy expects a map from name to URL:

```yaml
routes: { name: http://host:port }
```

The later message, `open /data/tls.key: permission denied`, comes from file permissions. Your key has mode `0600` and the proxy container runs as non-root, so it cannot read the file:

```bash
chmod 644 data/tls.key
```

**Callers get HTTP 500.** The cloudflared line `No ingress rules were defined` explains this one: cloudflared has no local target to forward to. On the cloudflared service, add `--url http://localhost:8080` and set:

```yaml
network_mode: "service:mcp-proxy"
```

**The tunnel is missing from the agent MCP server picker.** That list contains only tunnels that are in the session's workspace and hold at least one active certificate. If you have not yet registered a CA certificate, do so. If you have, check whether your session is open in a different workspace from the one where you created the tunnel, and switch to that one.

You also mentioned planning to confirm the fixes with `curl https://<proxy>:8080`. It will report `wrong version number` even when everything is correct, because the listener is plaintext WebSocket and TLS happens within the WS stream. Send a request through the Messages API or a Managed Agent to verify the tunnel.